**Q: In the litigation-legal setup, "both" and "varies by matter" sound like the same answer to the question about which side I represent. Aren't they?**

They are separate answers. The `/cold-start-interview` skill in anthropics/claude-for-legal records the side under `## Side` in the practice profile, in this form:

```
plaintiff | defense | both [default plaintiff/defense] | varies
```

"Both" is for a practice that regularly includes plaintiff and defense work. If you pick it, you are asked for a default of plaintiff or defense, and individual skills ask per matter when the side matters. "Varies by matter" is for someone with no strong default, and every matter gets asked.